M365 MCP Server for Claude and M365 MCP Client for Claude are the two application names under which blocked requests from Claude's Microsoft 365 connector can appear in Microsoft Entra sign-in logs. Because a request blocked by Conditional Access can be listed under either one, filtering the logs by the affected member is more reliable than filtering by application. Avoid the resource filter, which hides some of the rows.